Anthropic's customer-escalation skill, found in the customer-support plugin of the anthropics/knowledge-work-plugins repository, names Impact and Business among its categories of reasons to escalate an issue beyond support. Impact covers four conditions: multiple customers are affected, a production system is down, data integrity is at risk, or there is a security concern. Business covers three: a high-value customer is at risk, a breach of the SLA (service level agreement) is imminent or has occurred, or the customer is requesting executive involvement.